A legal operations manager is tidying an AI system register before circulating it, and the bracketed reminders scattered through the entries look to him like nervous clutter. He wonders whether Claude will produce the entries without them. Under the `/ai-inventory` skill, the EU AI Act inventory in the ai-governance-legal plugin of Anthropic's claude-for-legal repository, Claude is told not to strip `[verify]` tags from its outputs. The skill says of the tags: "They are not hedging — they are the point."

A tag marks a statement that a lawyer needs to check. In the skill's sample record it appears like this:

```yaml
tier_basis: "Annex III(4)(a) — employment, recruitment selection [verify against current AI Act text]"
```

The skill notes that article mapping is complex and that the AI Act is phasing in through 2027.